**Will the claude-desktop-buddy firmware run on any ESP32 board?**

Not as written. The firmware in anthropics/claude-desktop-buddy, Anthropic's example desk pet for the Claude desktop apps, targets ESP32 with the Arduino framework, but it depends on the M5StickCPlus library for three sets of drivers: display, IMU (the motion sensor) and buttons.

That leaves two options. You can use an M5StickC Plus board, which is the hardware that library serves. If you have a different ESP32 board, you need a fork of the firmware that swaps those display, IMU and button drivers for ones that match your own pin layout.